A client of a managed security service approved through Anthropic's Cyber Verification Program can be handed a report, a set of findings or a PR. The provider cannot give that client a way to use the model directly, nor pass along transcripts or the model's raw output. This restriction to finished artifacts holds continuously for every Approved End Customer of a Managed Service, and the Anthropic Cyber Defender Program Requirements name it Deliverables Only.